For a job-interview practice site, a C# developer wrote his own classes to represent "what the candidate said", "what the interviewer said" and "a piece of reply text". He now maps them by hand whenever the site talks to Claude without any beta features.

The Anthropic C# SDK already has these types, all in the namespace for non-beta requests and responses:

```csharp
using Anthropic.Models.Messages;
```

That line brings in `UserMessageParam` for the candidate's turns and `AssistantMessageParam` for Claude's turns. It also supplies the content types `ContentBlock` and `TextBlock`, along with `Model` and the request class `MessageCreateParams`.

These types go with calls through `client.Messages.*`. Calls through `client.Beta.Messages.*` use the types in `Anthropic.Models.Beta.Messages` instead, including a different `MessageCreateParams`.